**Estimating 34 conversations from a two-task probe**

Thirty-four conversations, 17 tasks at 2 reps each, made up the baseline that the support-desk as-tool example run in Anthropic's single-agent-loop-kit estimated before running it. Only two tasks had actually been measured, t08 and t09 at one rep apiece, and the 2026-10-09 plan flagged that narrow basis. Tasks in which the customer gives a serial number counted as heavy, and there were two of them. The command that extrapolated from this probe was:

```
estimate.py probe --tasks 17 --reps 2 --heavy 2
```